**Staring at IDs from the Messages usage report: what do `svac_` and `wrkspc_` stand for, and how do the others begin?**

Anthropic's example response for Get Messages Usage Report shows a different prefix for each kind of ID:

```json
"account_id": "user_01WxYzAbCdEfGhJkMnPqRsTu",
"api_key_id": "apikey_01BcDeFgHjKmNpQrStUvWxYz",
"service_account_id": "svac_01Hk3R9TWxq7CfQak00OiVw4",
"workspace_id": "wrkspc_01AbCdEfGhJkLmNpQrStUvWx"
```

There, `user_` begins a user account ID, `apikey_` an API key ID, `svac_` a service account ID and `wrkspc_` a workspace ID. A `service_account_id` can belong to an Anthropic-managed service account, such as one that runs Claude Managed Agents sessions, which the Service Accounts endpoints do not return. `GET /v1/organizations/usage_report/messages` is part of the legacy Usage and Cost API; new integrations should use `GET /v1/organizations/analytics/usage` in the Usage and Cost Analytics API.